**Estimating a Claude tier's low-effort cost before running it**

To estimate what a candidate Claude model tier costs at low effort without running the eval on it, take a token profile (billing texture) recorded at low effort and apply that tier's token prices. The old model's runs in the preliminary round-0 diagnostic supply such a profile. A team holding just the profile from the baseline's own effort first discounts it by the measured round-0 effort ratio. This effort-matched projection is the basis of the cost-plausibility screen.